Omar operates the machines that run his company's Claude Code sessions. He wants advance notice before their credentials lapse, and he wants to know whether people wait too long for a free machine.

Claude Code 2.1.346 added both to the self-hosted runner. A daily log warning starts 30 days before the environment secret expires, and a metric gives the secret's expiry time. Each runner's `/metrics` also gained an entry for how long sessions waited for a runner:

```
claude_code_self_hosted_runner_session_queue_wait_seconds
```

Omar can watch the expiry metric and chart the wait time. The release added one more aid: a log line that says what to do when a session can't start because git has no credentials. If that happens, the runner's log is where he should look.